**More volumes than sandboxes after a reinstall**

You may find that `kubectl -n cma get pvc` shows workspace volumes with no counterpart in `kubectl -n cma get sandboxes` after reinstalling the self-hosted Claude Managed Agents sandbox chart on GKE. They come from sandboxes that were deleted before owner references were updated to `agents.x-k8s.io/v1beta1`, an update (step 6 of the `v1beta1` move) that the reinstall requires afterward. A removed volume's files can't be recovered, so match names carefully. The only ones to delete are `workspace-<sandbox-name>` volumes whose sandbox no longer appears.